**Glossary: terms that govern output size on Claude Sonnet 5**

**Adaptive thinking.** The thinking mode that Claude Sonnet 5 uses by default. A Claude API request with no `thinking` field runs with it, whereas the identical request ran without thinking on Claude Sonnet 4.6.

**Effort parameter.** The setting that weighs intelligence against token spend, giving up capability in return for speed and lower cost. Claude Sonnet 5 accepts `low`, `medium`, `high`, `xhigh` and `max`. Both Claude Sonnet 5 and Claude Sonnet 4.6 default to `high`. Trying other levels is the way to tune usage further.

**`max_tokens`.** A hard limit on total output, covering thinking plus response text. Workloads that ran without thinking on Claude Sonnet 4.6 should revisit it, because thinking now draws on the same allowance.

**Headroom.** Spare room in `max_tokens` for thinking and tool calls. Claude Sonnet 5 needs it at `high`, `xhigh` and `max` effort.

**`stop_reason: "max_tokens"`.** The marker on a response that hit the limit. When Claude Sonnet 5 returns it along with a response that is nearly all thinking and an unfinished answer, adaptive thinking has used most of a tight budget on a long task. Increase `max_tokens` or lower effort to `medium`.

**Tokenizer.** The component that turns text into tokens. Claude Sonnet 5 uses a new one that yields about 30 percent more tokens for the same text, with the exact increase depending on content and workload shape. Together with default thinking, it explains why limits tuned for Claude Sonnet 4.6 might cut off equivalent output.